**Unified Claude on earlier Claude Desktop versions**

Unified Claude in Claude Desktop on third-party platforms (3P) normally turns a message sent from the home screen into a task, a conversation in which Claude has more tools than in a chat. Earlier app versions make two exceptions and start a chat instead:

* Before Claude Desktop 20.3155.0, on a device where the app finds that Claude's virtual machine can't run.
* Before Claude Desktop 20.10192.0, on a Windows device with the legacy `.exe` install.